**"did not run on this change" in Claude Approvals**

The comment saying that Approvals "did not run on this change" is one Claude posts on a GitHub pull request when the **Claude Approvals** check, which reports who still has to approve, is missing. Do what the comment says. One cause is a pull request that moves a file into or out of the paths that the policy's rules cover. Make that move in two pull requests: one adds the file under its new name, and the other removes the old one.